The bolna connector's write tools are the ones through which Claude makes changes on Bolna, a voice AI platform for building and running phone-calling agents. They cover three actions: creating an agent, updating an agent's prompts and settings, and deleting an agent. Even with these write tools, the connector cannot place calls, start batches, purchase phone numbers or spend balance.